# Easily Confused Pairs Among the `ant apply` Flags

Several flags of `ant apply` sound related but do different jobs. The command (`ant` CLI 1.30.0 or later) prints a plan for bringing Claude API resources in line with repository files, and it tracks what it manages in the lockfile `claude-lock.json`.

## `--yes` and `--dry-run`

Both are offered when a run has no terminal, in the message `cannot ask for confirmation without a terminal; re-run with --yes to apply, or --dry-run to see the plan only`. `--yes` skips the confirmation and applies, and nothing can be applied without it when there is no terminal. `--dry-run` prints the plan, changes no resources and doesn't write the lockfile, which suits a pull request step such as `ant apply --dry-run .`. Its exit code is 0 even when the plan is blocked.

## `--force` and `--prune`

These handle opposite kinds of mismatch. `--force` is for a resource that was changed, archived or deleted outside the files, for example in the Claude Console. It overwrites the edit or creates a replacement, so check first that nobody made other changes. `--prune` is for a resource that is still in the lockfile but that no file declares any longer. It archives the resource, or deletes it in the case of a skill.

## `--upgrade` and an ordinary reapply

A skill can be referenced by a URL of the form `https://github.com/<owner>/<repo>/tree/<branch>/<dir>`. Reapplying keeps such a skill at the commit recorded in the lockfile. Passing `--upgrade` resolves the URL again.

| Situation | Flag |
| --- | --- |
| Apply from CI | `--yes` |
| Preview for reviewers | `--dry-run` |
| Resource edited outside the files | `--force` |
| File removed, resource left behind | `--prune` |
| GitHub-hosted skill has newer commits | `--upgrade` |